**Q: New to this. What does a complete JSON body for creating a Claude API federation rule look like?**

Here is a full body for `POST /v1/organizations/federation_rules`:

```json
{
  "issuer_id": "fdis_01SDCCSbTxrXDpWc1phhtcfK",
  "match": {
    "claims": {
      "event_name": "push",
      "ref": "refs/heads/main",
      "repository_id": "123456789",
      "repository_owner_id": "987654321"
    }
  },
  "name": "prod-deploy-pipeline",
  "oauth_scope": "workspace:developer",
  "target": {
    "service_account_id": "svac_01SDCCSbTxrXDpWc1phhtcfK",
    "type": "service_account"
  },
  "workspace_id": "wrkspc_01AbCdEfGhJkLmNpQrStUvWx"
}
```

`issuer_id` picks the federation issuer whose tokens the rule accepts, and `match` holds the conditions that the verified JWT must satisfy. `name` is a slug that is unique in your organization. `oauth_scope` is granted on minted tokens, `target` is the identity they act as, and `workspace_id` is required unless `applies_to_all_workspaces` is true. The issuer and service account must already exist in the same organization, and the call needs an OAuth access token with the `org:admin` scope.